After updating his MCP client to protocol version 2026-07-28, Daniel saw it reject answers from an older server that his team still runs. His parser threw an error whenever a result arrived without a field naming its type.

That field is `resultType`, a string defined on `Result` in the Model Context Protocol schema and inherited by results such as `CompleteResult`, the answer to a `completion/complete` request. It tells the client how to parse the result object. Servers implementing version 2026-07-28 MUST include it, but servers on earlier protocol versions do not send it.

The backward-compatibility rule settles Daniel's bug: when a client receives a result from a server on an earlier version and `resultType` is absent, the client MUST treat the missing field as `"complete"`. His parser should apply that default instead of failing.